**The Plugins API update request moves a plugin forward or backward**

The update request of the Plugins API (Claude Enterprise organizations only) sets which version members are served:

```
POST /v1/organizations/plugins/{plugin_id}

{"served_version_id": "<version ID>"}
```

Its effect depends on the ID in the body. A new build's ID promotes that build, and an earlier version's ID performs a rollback. Each success has two side effects. The plugin's pin, which keeps later uploads from being served automatically, is set through the API again, and any wait is cancelled.